A newsroom's headline-suggestion tool runs in AKS pods and already depends on the Azure Identity client library. Adding the Claude API, its developer begins hand-writing an HTTP request that reads the pod's Kubernetes token file and trades it with Microsoft Entra.

With that library in place, the request need not be written. Under Entra Workload Identity, `DefaultAzureCredential` can obtain the Entra token for the scope `api://<APP_ID>/.default`, where `<APP_ID>` is the client ID of the app registration representing the Claude API audience. The library picks up `AZURE_FEDERATED_TOKEN_FILE`, `AZURE_CLIENT_ID`, and `AZURE_TENANT_ID`, which the workload identity webhook injects, and carries out the Entra exchange.

The developer supplies that token to the Anthropic SDK's `identity_token_provider` (the Python name; TypeScript uses `identityTokenProvider`). In Python, this is a function returning the Entra token string. The SDK then exchanges it at `POST /v1/oauth/token` and refreshes the Anthropic access token.